**Who's allowed to attach a service account to a Claude Platform workspace, and how do I audit which ones are already in it?**

Two kinds of member can do it: an organization admin, or an organization developer who is also Workspace Admin in that particular workspace. The Workspace Admin role alone doesn't qualify, so someone with the organization user role can't add one even if they administer the workspace.

Both tasks happen on the Service accounts page of the Claude Console, `platform.claude.com/keys/service-accounts`. To add an account, select **Add to workspace** in the account's menu or on the account's own page. To review a single workspace, filter the list by that workspace.